**In-flight async calls do not block Claude**

An in-flight async call is a tool call on the Claude API whose result has not come back yet. It does not stop the agent: Claude goes on working while the call runs. As a consequence, Claude can invoke a risky tool, such as one that pays a refund, before the approval or check that the tool depends on has passed. The application's code has to enforce that ordering.